A digital product head at a bulldozer manufacturer wants customers to see hazard insights inside the company's own software, not in a separate app they must switch to. Presien offers a route for this. The company, which runs computer vision on heavy machinery and uses Claude in its /loop platform, is offering OEM partners the ability to embed its intelligence directly inside their own platforms. OEM partners here means the manufacturers of excavators, mining trucks, bulldozers and other heavy machinery. According to Anthropic's case study of Presien, the offer works through MCP, the same approach Presien uses to connect Claude to its data, so partners get a native experience without switching tools.